**Q: So if I flip the short Operations page from morning-plant-pulse over to Week or Month, everything on the page recalculates for that period, yes?**

No. On this page from the Claude for Manufacturing plugin, the Day / Week / Month control affects only Output, Downtime, and Scrap, cost and quality. Exceptions, for example, cover the whole data window. Week means Monday to Sunday around the selected day. Month means the 1st through the selected day, and it is marked "Partial month" until the last day. You can also move from a longer period to a single day: clicking a day in any breakdown opens that day.